The launch checklist for a museum audio-guide writer includes the line "ask Anthropic to fire a dummy alert for our encryption key and our bucket." The developer assigned to it can't find a request that does so.

None exists. Organization webhooks on the Claude API (beta, header `webhooks-2026-10-07`) offer no test event for either group. `external_key.failed` and `external_key.recovered` concern customer-managed encryption keys, and they start only when the organization's key management service (KMS) really refuses Anthropic. `external_storage.failed` and `external_storage.recovered` concern customer-owned storage buckets, and only Anthropic's daily check starts them.

The checklist item can become a unit test that feeds the handler a fixture in the event format:

```json
{
  "type": "event",
  "id": "whe_8c1d5e2a9f4b7036d1e8a5c2f9b40d73",
  "created_at": "2026-11-20T09:14:07.482913Z",
  "data": {
    "type": "external_key.failed",
    "id": "ekey_011CZkZFr7KpXc4nMgSvQh3w",
    "organization_id": "org_011CZkZBj9RsYd3wNcHvKq6t"
  }
}
```